Focused review, analysis and generation work is what subagents are best suited to, according to Anthropic's claude-code-setup plugin. A subagent, in that description, is a specialized instance of Claude that has a context window and tool access of its own and operates in parallel with others. The explanation appears in the plugin's claude-automation-recommender skill, in a reference file named `subagent-templates.md`, published on GitHub in the claude-plugins-official repository.